A command-line helper for a brewery's ordering system sends a task to an agent, loads some local settings, and only then starts listening for output. Its log of the run sometimes starts partway through the agent's work.

The order of the two calls explains the gap. A Claude Managed Agents session's event stream delivers only events that occur after the stream opens. Whatever the agent emitted between the send and the connection does not arrive on that stream. The stream-first pattern fixes this by opening the stream and sending the message afterwards. In the TypeScript SDK:

```typescript
const stream = await client.beta.sessions.events.stream(session.id);
await client.beta.sessions.events.send(session.id, {
  events: [{ type: "user.message", content: [{ type: "text", text: "Check the order totals" }] }],
});

for await (const event of stream) {
  console.log(event.type);
}
```

A stream can also fail or end before the turn is over, so production code reconnects until it reads the status that ends the turn.